**Q: I installed `@anthropic-ai/sandbox-runtime` from npm in the usual way. I don't need to set `javaAgentJarPath`, right?**

Right. A normal npm install of Anthropic Sandbox Runtime (`srt`) finds the jar by itself under `vendor/java-proxy-agent/`.

The `javaAgentJarPath` option, available on macOS and Linux, holds the absolute path to `srt-proxy-agent.jar`. That file is the JVM agent that srt injects through the `JAVA_TOOL_OPTIONS` environment variable. The only consumers who need the option are those who bundle sandbox-runtime and ship the jar separately; they use it to tell srt where the jar is.